**We already run MCP servers internally and follow a zero-trust architecture. How are other companies hooking that kind of setup into Claude Desktop without loosening it?**

One pattern that enterprises use is to build a desktop extension as a secure proxy. A desktop extension is an installable package that runs a Model Context Protocol (MCP) server locally on the user's machine. In the proxy pattern, the extension stands between Claude Desktop and the company's internal MCP servers.

This arrangement gives the enterprise complete control over access, authentication and audit logs, and it keeps the zero-trust architecture in place. Once you've built such a custom extension, an organization owner can upload it to your organization.